**Ten minutes until a client call and I've lost track of where things stand. What can the Claude add-in in Outlook do for me?**

Ask Claude for Outlook for meeting prep with a prompt such as "Prep me for my 2pm" or "What's open with Dana before our call?" For your next event, Claude gathers the last thread with each attendee, along with any attached documents, into a one-page brief. The brief shows the open items and what each person last said.

The add-in is generally available on Pro, Max, Team, and Enterprise plans and through third-party platforms, but not on the Free plan.